**What carries over from a local experiment to production on a self-hosted Claude Managed Agents server**

A local experiment runs a single worker, the process that executes an agent's tools:

```bash
histchars= HISTFILE=/dev/null INPUTRC="$HOME/.config/cma/worker.inputrc" \
  ant beta:worker poll --workdir "$HOME/cma-workspace"
```

Some of this setup survives in production and some of it must go.

**Dropped: one process for all sessions.** The experiment's worker holds the environment key and runs every session's tools. Production starts a container for each session and runs `ant beta:worker run` in it, from an image that meets the custom sandbox image requirements. That container never gets the environment key.

**Kept: the shell settings.** They make the `bash` tool run commands as the agent wrote them. In production they move into the Dockerfile, joined by `TERMINFO`, above any `USER` line:

```dockerfile
ENV histchars=
RUN printf '\nset disable-completion on\n' >> /etc/inputrc
ENV INPUTRC=/etc/inputrc TERMINFO=/etc/terminfo HISTFILE=/dev/null
RUN test -r /etc/terminfo/d/dumb
```

The `/etc/terminfo` path fits Alpine with `bash` installed.

**Added: repository cloning.** The experiment's worker doesn't clone repositories. A production worker gets them from `cma-with-repositories`, started as `cma-with-egress cma-with-repositories ant beta:worker run ...`, or by the release archive's `kubernetes/sandbox/worker.sh`, which does this itself. Without the script, the session has no repository and the client sees no error.

**For teams arriving from the hosted service.** Workers that served Anthropic's hosted Managed Agents service borrow from both setups. The process that polls for work takes the base URL, environment ID, and environment key from the admin CLI's `export` lines, and starts with `histchars`, `HISTFILE`, and `INPUTRC` set. The session containers take the production changes, and each image needs checking against the requirements.